Each semester, an online tutoring service wants a fresh, separate project area for its math, writing and science assistants. A backend developer plans to script the setup, including the company's own encryption key, and asks for an `sk-ant-admin` key. The service runs on Claude Models on Google Cloud (Anthropic managed).

On that platform the job belongs in the Claude Console. Most endpoints of the Admin API, which manages an organization programmatically, are not offered there, and Admin API keys don't work. Workspaces are managed in the Console. Customer-managed encryption keys (CMEK) are registered, verified and attached in the Console as well, so the semester setup becomes a checklist for a person.

Reporting can still be scripted: the usage and cost analytics endpoints (beta) and the legacy usage report accept Google Cloud credentials with `roles/claude.admin` at the organization-level base URL.